**`/legal-response` and template updates**

The `/legal-response` skill of Anthropic's Legal Productivity Plugin does not regard its response templates as finished. It says that "Templates should be living documents" and directs Claude to suggest updates whenever the user modifies a templated response. The stated purpose is that the template can be improved over time. Claude looks for these templates in local settings, such as `legal.local.md` or a templates directory.